**What makes a gating grader trustworthy?**

*We've run evals for a long time, and some graders act as pass/fail gates for our Claude agent. Beyond rubric quality, what should I audit in them?*

Spot-check two properties in each grader your gates depend on. First, confirm that it reads the artifact the agent actually writes. Second, confirm that nothing outside the fixture, the case's own test setup, can flip its verdict. Look in particular at host repo state, pre-seeded files and the wall clock. A grader that escapes its fixture measures the environment rather than the agent. Run this audit before you start hill-climbing, that is, before the first round of changing the app and re-running the eval.